After two design studios merged, Tomás wanted one rule set for staff at both email addresses. He typed both company domains into a single field, separated by a comma, and the service that hands out Claude Code settings refused to start.

Tomás was editing a managed policy in `gateway.yaml`, the configuration file of the Claude apps gateway. Inside a policy's `match` block, which selects the users the policy covers, `email_domain` takes exactly one bare domain, such as `example.com`. Before checking it, the gateway trims the value and removes one leading `@`, so `@example.com` passes. If what remains still holds an `@`, whitespace, or a comma, the gateway stops at boot with an error that names the field. A comma-separated pair of domains fails for that reason.

A valid value looks like this:

```yaml
managed:
  policies:
    - match: { email_domain: example.com }
      code:
        permissions: { deny: ["WebFetch"] }
```